**A claim of minimal false positives in Claude Code security scanning**

False positives, meaning findings that flag a problem where none exists, are described as minimal in one security listing in the claude.com plugin marketplace. The same listing credits an extensive rule library as the basis for the analysis on offer, which includes static application security testing, software composition analysis and secrets detection. Both claims are the listing's own, and they describe the Semgrep plugin for Claude Code.